Claude Opus has more current models than any other Claude family. Six Opus aliases (recommended Claude API model IDs) are Active:

- `claude-opus-5-6`
- `claude-opus-5-5`
- `claude-opus-5`
- `claude-opus-4-8`
- `claude-opus-4-7`
- `claude-opus-4-6`

Every one of these six models has a context window of 1M tokens and a maximum output of 128K tokens, whether its version begins with 4 or with 5.